Someone maintaining a public library's reading-recommendation bot in Python wants to hand refused questions to a second model cheaply, but cannot tell where the refusal or its discount appears in the response.

Both are in `response.stop_details`. With fallback credit (beta, header `fallback-credit-2026-07-01`), a refusal has `type` equal to `"refusal"` and may carry `fallback_credit_token`. Passing that token on the retry to another model gets the retry billed at cache read prices, which differ by model. Here `response` came from `claude-opus-5-5`:

```python
details = response.stop_details
if details and details.type == "refusal":
    token = details.fallback_credit_token
    response = client.beta.messages.create(
        model="claude-opus-4-8",
        max_tokens=1024,
        cache_control={"type": "ephemeral"},
        messages=messages,
        fallback_credit_token=token or anthropic.omit,
        betas=["fallback-credit-2026-07-01"],
    )
```

The expression `token or anthropic.omit` leaves the parameter out when no token exists. A retry without a token bills the normal price and would run server tools again, so it should be skipped if the refused response used them.